**Admin API returns 400 `cannot_remove_last_rbac_role`. Meaning?**

Your request would leave the Claude Console organization with no admin, so the Admin API refused it. You'll find the code in the response's `error.details.error_code` field.

Suppose the organization has a single admin and you try to remove that person with `DELETE /v1/organizations/users/{user_id}`, or take away their admin role with `POST /v1/organizations/users/{user_id}`. Either would leave nobody in the role.

The fix is a matter of order. Make someone else an admin first, and then send the original request again. Granting the admin role through the API requires a credential that can manage admins, such as a token from an admin's `ant` CLI sign-in.